Lucía reloaded her VS Code window after lunch and was puzzled: the Claude conversation she kept beside her source files reappeared, but the one docked at the side of the window did not.

In the Claude Code VS Code extension, what returns after a window reload or a VS Code restart depends on where the chat panel lives. A conversation in an editor tab comes back with its tab. A conversation in the sidebar comes back if she sent a message, or Claude finished responding, within the last 10 minutes. Her sidebar chat had been quiet for an hour, so it fell outside that window.

She can resume it herself. Lucía clicks the **Session history** button at the top of the chat panel and selects the conversation from the list.